**Reading `async_tools` throws in Java**

*My Java worker handles Claude Managed Agents sessions created by other services, so it reads `async_tools` to decide how to answer tool calls. Against our self-hosted server, that read throws an error. Is it a bug in my code?*

Your approach is right in general. Session responses include `async_tools`, the setting that lets the agent keep working while calls run, and code handling a session it didn't create should check it.

The exception is a self-hosted Claude Managed Agents server, which leaves the field out of its responses. Reading the missing field throws an error in the Java, C# and PHP SDKs. Avoid that read when talking to a self-hosted server, where async tools should be off anyway.